**What does Bing see when Claude searches for images?**

I'm an Owner on Claude Enterprise and I'm about to enable image search results. Before I do, I'd like to tell people what leaves Claude. Does their full message go to Bing?

**Answer:** Their messages don't go to Bing. Bing Image Search powers Claude's image results, but Claude transforms each query into a generic search request and sends that in place of the user's prompt. One further item can be shared: when a user clicks a URL associated with an image, Bing also receives anonymized click data. Microsoft's privacy policy governs the data that Bing gets. Team plans, where image search results are on by default, handle this the same way.